**Before I enroll a filtered list through Common Room's contact-actions skill, what will I get to see? And what if my filter catches too many people?**

The skill has Claude preview a filter run by calling commonroom_list_objects with the final filter and `"recordCount"` in properties, which gives the total. Claude is then to show you the count, a plain-language summary of the filter, the exclusions, and 5–10 sample rows with the signal that qualified each contact. If more than 1,000 contacts match, the audience has to be narrowed, because the action would refuse the run. At the other end, if fewer than 5 match, Claude offers to widen it.